**How to run the Memory MCP server and add it to Claude**

Memory is one of the official Model Context Protocol (MCP) reference servers. It is TypeScript-based, and TypeScript-based reference servers can be used directly with `npx`.

**Step 1: Choose an exact version.** Look at the npm page for `@modelcontextprotocol/server-memory` to find the current version. The examples here use 2.2.2. Always name an exact version; the `@2.2.2` suffix that does so is called the pin.

**Step 2: Run the server directly.**

```bash
npx -y @modelcontextprotocol/server-memory@2.2.2
```

**Step 3: Add it to Claude's configuration.** Claude's configuration lists MCP servers as named entries under the `mcpServers` JSON key. An entry has a `command`, an `args` array and, when the server needs environment variables, an `env` object. The shell command from step 2 splits across the first two fields: `npx` becomes the `command`, and the remaining words become the `args`.

```json
{
  "mcpServers": {
    "memory": {
      "command": "npx",
      "args": ["-y", "@modelcontextprotocol/server-memory@2.2.2"],
      "env": {
        "MEMORY_FILE_PATH": "/path/to/memory.jsonl"
      }
    }
  }
}
```

**Step 4: Set the memory file path.** Replace `/path/to/memory.jsonl` with your own location. The `MEMORY_FILE_PATH` environment variable gives the path of the `.jsonl` memory file, and it belongs in `env`.

**Step 5: Maintain the pin.** When a security fix for the package is released, change the version number in `args` to the fixed release. The pin applies to the Memory package itself and does not cover that package's dependencies.